**Request volume for a Claude directory server**

If a `tools/call` request to a published Claude directory server is retried, the retry adds to the server's request total, and a call rejected over authentication adds to it as well. An `initialize` or `tools/list` message adds nothing. This total measures requests received by Anthropic over the last 30 days, not people, and it appears among the developer portal's beta metrics as Tool calls (30d).